**Beta features: what the label implies**

Beta features on the Claude API, enabled with the `anthropic-beta` header or the SDK's `betas` parameter, are experimental. Four cautions come with that status. A beta may have breaking changes, which arrive with notice. It may be deprecated or removed. Its rate limits or pricing may be different, and it may not be available in all regions.